**Which parts of sandbox token delivery are my job?**

*Scoping the work for an agent product on Claude Platform Linked billing. Refreshing happens on our servers, and agents run in sandboxes. What's left to build in between?*

Two pieces. First comes the channel: your back end sends each newly refreshed customer access token into the sandbox over a channel that you build yourself. Second is the receiver: code inside the sandbox, running as the agent's user, takes the token and writes it to a credentials file for the client to read.

The receiver writes into a `credentials` directory with mode `0700`, creating a new `0600` file and renaming it over the old one. Refresh tokens stay in a secret store that only your refreshing service can read. Linked billing runs on Claude Platform OAuth, which is in beta.